Lucía wrote her own Express check that reads the login header on her team's MCP server and returns the same error for everything. Clients can't tell whether the user must sign in or simply lacks a permission.

She can replace it with `requireBearerAuth` from `@modelcontextprotocol/express` in the MCP TypeScript SDK. It runs her token verifier on every request. A missing or invalid token gets a `401` challenge, while a missing scope (a named permission such as `mcp:tools`) gets a `403` challenge. The example for protocol version 2026-07-28 configures it this way:

```typescript
const requireAuth = requireBearerAuth({
  verifier: { verifyAccessToken },
  requiredScopes: ["mcp:tools"],
  expectedResource: MCP_SERVER_URL,
  resourceMetadataUrl: getOAuthProtectedResourceMetadataUrl(MCP_SERVER_URL),
});
```

`verifyAccessToken` is her own function that validates a token, and `MCP_SERVER_URL` is the URL clients connect to. `expectedResource` needs `@modelcontextprotocol/express` 2.0.2, since earlier versions ignore it.